**Components of a Claude Code agent team**

An agent team in Claude Code has four components. The team lead is the main Claude Code session, which spawns teammates and coordinates work. Teammates are separate Claude Code instances that each work on assigned tasks. The task list is a shared list of work items for agents that have the Task tools. The mailbox is the messaging system that agents use to communicate with each other. Agent teams are experimental and disabled by default; setting `CLAUDE_CODE_EXPERIMENTAL_AGENT_TEAMS=1` in settings.json or the environment enables them.